**Q: Aren't Zoom's Meeting SDK and Video SDK basically interchangeable? I assumed Claude could suggest either one.**

The Zoom plugin's choose-zoom-approach skill does not treat them that way. This partner-built skill, in Anthropic's knowledge-work-plugins repository, gives Claude two guardrails that keep the SDKs apart:

- "Do not recommend Video SDK when the user actually needs Zoom meeting semantics."
- "Do not recommend Meeting SDK when the user needs a fully custom session product."

Each rule blocks one direction of the mix-up. A user who needs real Zoom meeting semantics should not be pointed to the Video SDK, and a user building a fully custom session product should not be pointed to the Meeting SDK. The skill's decision table matches this, assigning embedded Zoom meetings to the Meeting SDK and fully custom video experiences to the Video SDK.